# Monitoring note: counting schema misses that error dashboards can't see

A dashboard built on HTTP error rates will miss most schema failures in Claude structured outputs. On models later than Claude 5.5, a response that doesn't match its JSON schema can end with the stop reason `schema_enforcement_failed`. On the Claude API this is normally not an error, and the exceptions come from particular platforms and features such as Amazon Bedrock and message threads.

**Count the stop reason.** The status code is 200, so the metric has to read `stop_reason`. The `stop_details` field adds nothing here, because it is `null` (`None` in Python, `nil` in Ruby, `Optional.empty()` in Java). Streaming clients find the stop reason in the `message_delta` event.

**Include these responses in spend reports.** They are billed even though `content` can be empty and the JSON can be cut short or missing entirely.

**Look inside successful batch results.** A batch result for such a response has the type `succeeded`, so a count of result types will report it as healthy.

**Expect ambiguity with OpenAI SDK compatibility.** There, `finish_reason` is `length`, the same value that appears at the token limit. A spike in `length` can come from either cause.

**Give Amazon Bedrock its own rule.** Bedrock is the platform where an error metric does fire. The request returns a 400 error, or a stream ends with an error, in place of a 200 response that carries the stop reason. For JSON outputs, the 400 error contains the text "the response could not be completed to match the schema," which an alert can match. The error on a Bedrock stream might not state the reason, so a text match can undercount streamed failures.